# Five mistaken assumptions about Claude Tag Bundle credentials

Bundle credentials are the secrets that Claude Tag applies when Claude calls an outside service from Slack. The Claude Tag API (beta, Claude Enterprise organizations only) can add, read, update and delete them. Each assumption below leads to a real mistake.

**"Sending one header in an update adds it to the others."** A list in an update request replaces the stored list. If a `bearer` credential needs two headers and you rotate it with one, only that one remains, so send all of them. Fields that you omit from the request are different: they keep their stored values.

**"Once the update succeeds, the old secret can be revoked."** The changeover takes up to about a minute, and it includes work that Claude has already started. Leave the old secret valid at the service for a few minutes after rotating.

**"Deleting the credential kills the secret."** Deletion only cuts off the access that the credential gave Claude, within about a minute. The outside service still accepts the secret from anyone who has it. After a leak, revoke it at the service in addition to deleting it from the Bundle.

**"A deleted credential can be restored."** There is no undo. Adding the credential again requires your own copy of the secret, and no response from the Claude Tag API contains it.

**"API keys can only touch credentials that the API created."** Any key with the `write:claude_tag` scope can update or delete credentials that people added elsewhere, such as in claude.ai. The exception is a read-only credential, one whose `read_only` field is `true`. Because the scope reaches this far, hand it to as few key holders as you can.